`name`, `environment_id` and `description` are string parameters of Update Deployment (`POST /v1/deployments/{deployment_id}`), the beta Claude API endpoint for Claude Managed Agents deployments. `name` is the human-readable name; it must be non-empty and has a maximum length of 256 characters. `environment_id` is the ID of the environment where sessions run, up to 128 characters. Neither of those two can be cleared. `description` allows up to 2048 characters, and an empty string or null clears it.